Suppose a user asks a question about a product, and the answer sits in a set of manuals. At runtime, the passages relevant to the question are pulled from those documents. They are placed in the context window of a language model such as Claude, alongside the user's original question, and the model lets them guide what it writes. Pairing a retrieval step with a generation step in this way is called retrieval augmented generation (RAG).